# Timeline of a math-proof siege run

The siege skill of the math-proof plugin for Claude Code works on one hard mathematics problem through a judge, which writes questions and assesses answers, and workers, which answer them. Named settings mark the stages.

**Opening rounds (before round ESC_ROUND).** The judge writes self-contained questions, which the skill calls queries, at most WAVE of them in a round. A fresh worker receives each one and sees nothing but that query and the problem statement.

**Every round, once answers arrive.** The judge reads them, rewrites the running summary, and extends the ledger, a list of claims marked PROVED, REFUTED or OPEN. One of these claims is the goal.

**Whenever a complete argument appears.** If an answer contains a full written proof or disproof of the goal, two more workers go through that exact text line by line. After both pass it, the judge either concludes or raises the goal to a more significant statement. No other way of concluding exists before round MIN_ROUNDS.

**From round ESC_ROUND on.** If no complete proof or disproof is in hand, a round may carry up to WAVE_DEEP questions, which go to higher-effort workers. At most two of them may aim elsewhere; the rest target the one statement the proof still lacks.

**Round MAX_ROUNDS.** This is the upper limit on the number of rounds.

**After the rounds.** The judge writes `proof.md` as a self-contained document, a worker checks it, and the judge finalizes it. Extra revision passes and a last wave of full proof attempts are inserted before finalizing, unless the final goal was both proved and checked twice during the rounds. A Status section in `proof.md` states what is proved and what is not.